**Q: Is there a quick way to tell whether my project is a good match for Zoom MCP?**

There is a checklist for it. The "APIs vs MCP Routing" guide, in the partner-built Zoom plugin for Claude that lives in Anthropic's `knowledge-work-plugins` repository, includes an MCP fit checklist. It says to use the `zoom-mcp` skill when you are doing any of the following:

- Building custom tools for AI models.
- Creating data integration services for AI assistants.
- Developing specialized assistants that need tool discovery.
- Extending AI capabilities with external services via MCP.
- Building enterprise AI solutions that need interoperable agent tooling.

All five items concern AI models, assistants or agents, in line with the guide's view that Zoom MCP suits AI-driven tool-based workflows.